**What to gather before asking Anthropic for more room**

The lead developer of a recipe-scaling app wants both more throughput and a bigger monthly ceiling on Claude Models on Google Cloud (Anthropic managed), the Claude API that Anthropic runs and that is reached through Google Cloud. One form covers both: **Request higher limits**, on the Claude Console's **Rate limits** page. Every field must be filled:

- **Which models?**: the models that need higher limits.
- **Peak tokens per minute**: **Input** and **Output** values.
- **What are you building, and why do you need higher limits?**: the use case and the reason. A higher monthly spend cap is requested here too.
- **Expected monthly spend**: a whole number of US dollars.
- **Contact email**: one address for the reply.

Rough estimates are acceptable. Organizations with HIPAA readiness, zero data retention (ZDR), or customer-managed encryption keys (CMEK) can't use the form.